`Couldn't start the local listener that receives the browser sign-in. Try again.` is a Claude Code error meaning the sign-in stopped. Claude Code couldn't open the port on `127.0.0.1` where the browser returns the sign-in result. One example of when it appears is piping input into `claude auth login`. Run the same command again first. If it stops the same way, sign in with a token or API key instead of the browser. If you had piped input, you can instead run `claude auth login` in a terminal, where it can accept a pasted code.